# How to get Claude Science running code on your own computer

Claude Science (beta, paid Claude plans) can run code on your computer through the Claude desktop app. Follow these steps when code isn't running there. Steps 2 and 3 refer to notices above the message box.

**1. Give permission.** The desktop app may ask whether Claude can use your computer. Select **Allow for 30 days** to run code on it. If you said no before, go to **Settings > Desktop app** and turn on **Allow Claude access to this computer**.

**2. Clear "Code can't run on this computer yet."** Select **See how to fix** in the desktop app. The remedy depends on the cause: reinstalling the app, updating the operating system, or, on Windows, turning on **Virtual Machine Platform** in **Windows Features** and restarting. In the meantime code runs in the cloud, as long as your organization allows that.

**3. Clear "Can't reach" plus your computer's name.** Confirm that the computer is awake, is online, and has the Claude desktop app open. A VPN or firewall may also be blocking the connection. Select **Try again** afterward.

**4. Deal with memory failures.** Code in the virtual machine on your computer can stop with **Out of memory** or `failed: oom`. Raise the memory limit, and ask Claude for another attempt.

The desktop app may instead show **This analysis ran out of memory**, with a button such as **Raise limit to 12 GB**. Select it and follow the steps. Any jobs that are running will stop when the new limit is applied, so check for work in progress first.